A Makefile for a quilt-pricing agent has one target that starts the local server and another that lists agents. The author can't decide whether to export the connection variables for the whole file or not at all.

Neither works with the self-hosted Claude Managed Agents Compose stack. The `ant` CLI needs `ANTHROPIC_BASE_URL` and `ANTHROPIC_API_KEY` (the server API key) for every command, or it calls the hosted service. Where a shell doesn't keep variables between commands, they are set each time:

```bash
ANTHROPIC_BASE_URL=http://127.0.0.1:8400 \
ANTHROPIC_API_KEY=$(grep '^CMA_SERVER__API_KEY=' .env | cut -d= -f2) \
ant beta:agents list --format raw
```

Compose should not see them. If `docker compose up` inherits those values, it passes them on and the server calls itself instead of the Claude API. This prefix removes them:

```bash
env -u ANTHROPIC_BASE_URL -u ANTHROPIC_API_KEY -u ANTHROPIC_AUTH_TOKEN docker compose up --build -d
```